Because a reorder plan is a buy decision and not prose, an owner whose format preference is "best for skill" receives it as a visual artifact, which is also the default. The format is read from the stored `Output preference` in the `## Business context` block, following the shared style guide rule in `../../shared/artifact-style.md`, and falling back to a markdown file by default is ruled out. Claude gets these delivery instructions from the restock skill in the Small Business plugin by Anthropic.